A data analyst named Kofi follows a long cleanup job from his tablet while Claude Code works on his office desktop. After a disconnect, the desktop terminal shows `Previous session is unavailable — run /remote-control to start a new one`, and he worries that the work is lost.

His local session is still running. Only Remote Control, the Claude Code feature that links a browser or the Claude mobile app to a session on his machine, is off in the meantime. At the Claude Code prompt he types:

```text
/remote-control
```

That command starts a new Remote Control session under his current login. One side effect matters to Kofi: if he runs `/remote-control` after this message without restarting Claude Code first, Claude Code leaves the conversation's earlier messages out of the new session, so his tablet won't show them.